**Q: On the second call of a Claude upload, after `requestState` checks out, what do I verify about the file? The upload URL may still be live.**

Deal with the live URL first. Under the experimental `io.modelcontextprotocol/files` MCP extension, if the upload target can still overwrite the staged file, copy the file to a place in staging that is new for each call and that the target can't write. Use that copy from then on. Next:

* Confirm with your storage that each file you gave a target arrived.
* Check its size.
* Check its bytes if the tool restricts the type.
* Verify its digest if your schema requires one.

If a check fails, return a result with `isError: true` and don't run the tool.